`attemptToStartRecording()` starts a local recording in the Zoom plugin's Windows Meeting SDK example. It runs the permission helper `canStartRecording()` and returns if that fails; when a permission request was sent, a callback triggers another attempt once privilege is granted. When the check passes, it declares `time_t startTime` and passes it to `StartRecording`, which fills in the start time.

```cpp
void attemptToStartRecording() {
    if (!g_recordController) return;
    
    if (!canStartRecording()) {
        return;  // Permission request will trigger callback when granted
    }
    
    time_t startTime;
    SDKError err = g_recordController->StartRecording(startTime);
    
    if (err == SDKERR_SUCCESS) {
        std::cout << "Recording started at: " << startTime << std::endl;
    } else {
        std::cerr << "Failed to start recording: " << err << std::endl;
    }
}
```